To confirm that he understands everything in a code change, Anthropic's Thariq Shihipar requests an HTML report from Claude. The report covers context, intuition and what was done, and it ends with a set of questions on the changes that he is required to pass. That request is the sample prompt for the quizzes pattern in "A field guide to Claude Fable 5: Finding your unknowns," which is dated July 6, 2026.